**I'm a first-time founder with no idea how to structure a cap table, and I can't really afford advisers. What does Anthropic's playbook suggest AI can do here?**

"The founder's playbook: Building an AI-native startup" frames conversational intelligence and research as an "on-call expert for every domain", and cap table structure is one of its own examples. The others are what a defensible product roadmap looks like and what should be included in an enterprise software contract. Questions like these, Anthropic says, all used to have one answer: find someone who knows. For a bootstrapped or pre-seed founder, that could mean time spent gathering knowledge instead of building, or possibly burning a chunk of early capital on a consultant.